A marketing agency's operations developer downloads a spend file by hand every week to see which claude.ai projects were in use, then labels them by client. She wants a scheduled job to find those projects instead.

The Claude Enterprise Analytics API can supply the IDs that the project tag endpoints (beta) need. The endpoint depends on the kind of project. For classic projects, the job calls Get Chat Project Usage. For projects in the new projects experience, it calls:

```
GET /v1/organizations/analytics/projects
```

Both return the ID in `project_id`. The Analytics API must be turned on, and the key needs the `read:analytics` scope.

These endpoints list projects with activity in the period that the job asks for; for classic projects, that means chat activity. An agency with both kinds of project calls both endpoints, and projects without activity in the period won't appear.